A junior engineer is flattening skill analytics into a warehouse table. His loop reads the same count key from every product block, and the chat column comes out empty.

In Get Skill Usage rows (`/v1/organizations/analytics/skills`, Claude Enterprise, `read:analytics` key), chat uses a different key from the other surfaces. `chat_metrics`, for claude.ai, reports `distinct_conversation_skill_used_count`. `claude_code_metrics` and `cowork_metrics` report `distinct_session_skill_used_count`. Office Agent nests that session count one level deeper, once per Office product:

```json
{
  "chat_metrics": { "distinct_conversation_skill_used_count": 0 },
  "claude_code_metrics": { "distinct_session_skill_used_count": 0 },
  "cowork_metrics": { "distinct_session_skill_used_count": 0 },
  "office_metrics": {
    "excel": { "distinct_session_skill_used_count": 0 },
    "outlook": { "distinct_session_skill_used_count": 0 },
    "powerpoint": { "distinct_session_skill_used_count": 0 },
    "word": { "distinct_session_skill_used_count": 0 }
  }
}
```

His loader needs the conversation key for chat and four separate lookups inside `office_metrics`.